Everything worked on Monday. After an app update on Tuesday, a records officer can still sign in to Claude Desktop, but her Cowork task will not run. Her agency uses Claude for Government and recently began blocking `*.claude.ai`.

That wildcard also blocks `downloads.claude.ai`. On devices installed with the standard installer, the block prevents Chat conversations, Cowork tasks, and Code sessions from starting unless the app has already downloaded the components they need from that host. App updates often change those components. The sandbox virtual machine, which runs shell commands in Cowork and Advanced file analysis in Chat, then cannot start until the app has downloaded the new versions.

Her IT team can let devices reach `downloads.claude.ai`, or it can use the offline installer variant, which includes those components and is not affected by the block.